**An exception shared by GKE, EKS, and other clusters**

Whichever Kubernetes cluster hosts your Claude Managed Agents (beta) sandboxes, one set of destinations isn't governed by the sandbox network rules: ports on which the nodes themselves listen. No egress mode brings them under control, so isolating the nodes is work for whoever operates the cluster. The rules with this exception are the network policies that the `cma-sandboxes` Helm chart installs.